The month-summary skill, included in the Order Management for Etsy plugin in the Claude marketplace, sums up a seller's Etsy orders for a month. Its summary covers the number of orders, items, order value, top products, options and countries. It is meant for when a seller wants an order report, asks what sold best, or compares two months.